Rockhopper MCP, which connects governed files to an AI assistant and appears in the Claude marketplace, lists preparing reports or board decks as one of its uses. In that situation a user can pull the latest approved version of a model or metric directly into the draft being written. Rockhopper says the result is that users are "never working from a stale copy."